A reviewer has been handed a patch to the download script in claude-agent-sdk-python and needs a throwaway copy of the project where she can run it and inspect what it tried to do.

The `verify` skill supplies such a harness. It creates a directory with `mktemp -d`, copies in the four build scripts and writes a sample pinned version as `__cli_version__`:

```bash
SB=$(mktemp -d); mkdir -p $SB/stub $SB/home $SB/repo/src/claude_agent_sdk
cp scripts/{download_cli.py,build_wheel.py,update_cli_version.py,_cli_version_validation.py} $SB/repo/scripts/
printf '__cli_version__ = "2.1.208"\n' > $SB/repo/src/claude_agent_sdk/_cli_version.py
```

Once stub tools are placed in `$SB/stub` and made executable, she changes into `$SB/repo` and runs the script under `env -i`, setting `HOME`, a `PATH` that starts with the stub directory, `MARKER` (the file the stubs log to) and `CLAUDE_CLI_VERSION`:

```bash
env -i HOME=$SB/home PATH=$SB/stub:/usr/bin:/bin MARKER=$SB/m \
    CLAUDE_CLI_VERSION=2.1.208 .venv/bin/python scripts/download_cli.py
```